A restaurant group's purchasing agent places supplier orders through an outside tool server. The managers want to sign off on every order. The developer picked the setting that lets the server decide, expecting prompts, and then found an order that went through with nobody asked.

In Claude Managed Agents (beta), that setting is the `auto` permission policy. Under `auto` the server determines whether to allow a call, deny it, or ask you, so it can run a call without approval. When a person must approve each call, the right policy is `always_ask`, which makes every call wait for approval.

The fix is `"permission_policy": {"type": "always_ask"}` inside `default_config` on the supplier's `mcp_toolset` entry, the item in `tools` that represents the MCP server's tools. The third policy, `always_allow`, runs calls without a check and belongs only on an MCP server that you trust.